**I broke the prefix deliberately and nothing got reported. Is the check just not running?**

Look at your history first, because it may contain no thinking block to invalidate. The Claude API's prefix check tests whether content before a thinking block has changed, and with the beta header `thinking-binding-controls-2026-08-01` and `prefix_mismatch_behavior` set to `"drop_block"`, failures show up in `input_transformations`. A history without thinking gives that array nothing to list.

This happens easily: under adaptive thinking (`"type": "adaptive"`), a model such as `claude-opus-5-6` can skip thinking when a prompt is easy. Open the session with something that takes work, like "How many positive integers below 500 have exactly 6 positive divisors?", then confirm in Python that the first response thought:

```python
assert any(block.type == "thinking" for block in response.content)
```